# Setup review: a Claude user's remote MCP connectors

These notes review how a colleague set up Custom Connectors, the feature that links Claude (Desktop or browser) to remote MCP servers. A remote MCP server is an internet-hosted Model Context Protocol server that exposes tools, prompts and resources.

**Finding 1: a server URL was pasted from an anonymous forum post.**
Nobody confirmed who runs this server. The authenticity of a remote MCP server should always be verified before connecting, and only servers from trusted sources should be connected at all. Obtain the URL from the server's developer or administrator.

**Finding 2: the authentication prompts were accepted without reading.**
During authentication, the user should review the permissions that the server requests. Caution is called for whenever a server would be granted access to sensitive data or systems. As a further control, clicking the server in the Connectors settings allows specific tools to be enabled or disabled and usage limits to be set.

**Finding 3: nobody can say what each connector is for.**
The colleague could not match several of the connectors to any piece of work. For clarity, arrange connectors by purpose or project, so that each one has an evident reason to be there.

**Finding 4: connectors from finished work are still in place.**
Two servers have gone untouched since their project ended. Remove them, and make the check a habit: go through the connectors regularly and take out any that are no longer used. That routine serves tidiness and security alike, since it keeps the workspace organized and secure.